**Q: How is Claude supposed to pick word bank terms when differentiating a social studies lesson, and how many?**

Anthropic's `k12-lesson-differentiation` skill tells Claude to extract 4–6 key terms from the lesson's own source material, and those terms become the word bank. Its social studies reference treats content vocabulary as the primary gate to a lesson: these are the specific terms students need in order to access the sources and tasks. For that reason vocabulary counts as a prerequisite under rule R3 (teach-up via prerequisites), not just as a UDL (Universal Design for Learning) feature, even though rule R8 also requires it as a UDL default across all tiers.